**`parentSettingsBehavior` for a WSL distribution**

`parentSettingsBehavior` is a key in Claude Code managed settings. Setting it to `"merge"` fixes a WSL (Windows Subsystem for Linux) distribution where those managed settings replace the organization's Claude Desktop policy. The key belongs in the Claude Code managed settings that the distribution uses:

```json
{
  "parentSettingsBehavior": "merge"
}
```

A `policyHelper` is an exception to merging: Claude Code never merges Claude Desktop's values with a helper's output.